Front-end developer Jonas wants a running display of cost and time in Claude Code, and JavaScript is the only language he likes maintaining. His first attempt parsed the input before all of it had arrived.

The Claude Code status line runs any script he configures, passes it JSON session data on stdin and shows its output in a bar at the bottom. Node.js reads stdin asynchronously, so the script collects chunks with `process.stdin.on('data', ...)` and calls `JSON.parse` only in the `'end'` handler. Optional chaining with `|| 0` covers missing or null values, and `cost.toFixed(2)` formats the estimated cost.

```javascript
#!/usr/bin/env node
let input = '';
process.stdin.on('data', chunk => input += chunk);
process.stdin.on('end', () => {
    const data = JSON.parse(input);
    const model = data.model.display_name;
    const cost = data.cost?.total_cost_usd || 0;
    const durationMs = data.cost?.total_duration_ms || 0;

    const durationSec = Math.floor(durationMs / 1000);
    const mins = Math.floor(durationSec / 60);
    const secs = durationSec % 60;

    console.log(`[${model}] 💰 $${cost.toFixed(2)} | ⏱️ ${mins}m ${secs}s`);
});
```